The `vault_credential` prefix covers four Claude Managed Agents webhooks about credentials held in vaults:

- `vault_credential.created` reports a new credential.
- `vault_credential.archived` reports archival, done directly or through archiving the vault.
- `vault_credential.deleted` reports deletion, done directly or through deleting the vault. Nothing remains to fetch, so the event is final.
- `vault_credential.refresh_failed` reports that an MCP OAuth credential failed to refresh.